`claude[bot]` is the account of the Claude GitHub App (https://github.com/apps/claude). On github.com, it is the account under which PR Steward posts its comments. PR Steward is the Claude Code agent that works on pull requests you open, pushing commits for review feedback and attempting to fix failing checks and merge conflicts in repositories where it is turned on.